A finance analyst named Tomás wants a spreadsheet with one line for each model and day. His first request came back with a single line covering the entire week.

That is the default behavior of the Claude API's Get Token Usage By Dimension endpoint, which is in beta and requires a `read:analytics` or Admin API key. With no `group_by[]` and no `time_bucket_width`, the `data` array holds one row. Adding both gives him what he wants:

```
GET /v1/organizations/analytics/usage?starting_at=2026-03-02T00:00:00Z&ending_at=2026-03-09T00:00:00Z&group_by[]=model&time_bucket_width=1d&order_by=time&order=asc
```

Now `data` contains `BetaAnalyticsUsageItem` rows, one for each combination of model and daily bucket that has usage, sorted as `order_by` and `order` specify. Each row's `group` object carries the dimension values. Only the dimensions named in `group_by[]` are populated, so `group.model` is filled in here while `group.product` stays null.